# Troubleshooting: missing values in chat project analytics

These entries cover the Claude API endpoint Get Chat Project Usage, `GET /v1/organizations/analytics/apps/chat/projects`, which Claude Enterprise organizations call with a `read:analytics` API key.

**Symptom: rows have no `user_id` or `rbac_group_id`.**
The endpoint's sample response displays `rbac_group_id`, `rbac_group_name` and `user_id` together on one row, which can suggest that they always arrive. All three are optional. A row includes `user_id` only if the request contained `group_by[]=user_id`, and it includes `rbac_group_id` only if the request contained `group_by[]=rbac_group_id`. Add the grouping that you need.

**Symptom: `rbac_group_id` is there but the group's name is not.**
The display name `rbac_group_name` accompanies the id when name resolution is available. It is null if the group has been deleted or its name could not be resolved. Use `rbac_group_id` as the stable key.

**Symptom: a date parser fails on `created_at`.**
The field normally holds the project's creation time in RFC 3339 format, for example `"2019-12-27T18:11:19.117Z"`. A project that was deleted before attribution was recorded has null there instead. Test for null before parsing.

**Symptom: some projects never show up in the export.**
Look at `next_page` in the response. A string value means that more results are waiting. Send that string as the `page` query parameter on another request, and keep going until the field is null. The cursor is opaque, so pass it along as received and do not try to interpret or construct it. Grouped responses paginate through `next_page` in the same way as ungrouped ones.